A developer running an MCP client on their own, perhaps to reach a local server or to use MCP prompts or resources, has to translate between MCP types and Claude API types. The SDK's client-side MCP helpers perform that conversion. A developer who simply wants Claude to call tools on a remote MCP server, with no client to operate, uses the MCP connector on Claude Platform instead.